An AI agent that needs to interact with the Stripe API, or to search Stripe's documentation and support articles, can do so with a set of tools defined for that purpose. Those documentation pages and support articles are part of Stripe's knowledge base. The tools are defined by the Stripe Model Context Protocol server, abbreviated as the Stripe MCP server, which is offered in the Claude marketplace as the Stripe connector.